A procurement officer at a manufacturing company receives a request from the sales team for a presentation-building product. Her company has already committed spending to Anthropic, and she wants to know whether the new purchase needs separate money or can count against what is already agreed.

The product is Gamma, a visual communication platform powered by Claude, and it is available to buy through the Claude Marketplace. An organization with an existing Anthropic commitment can apply that commitment to Gamma, so her company's agreement is relevant to this purchase. The condition is that the commitment already exists. To proceed, she can use the "Request to buy" option on Gamma's marketplace listing, which also invites organizations to contact the team to find the right path for buying.